## Welcome note: looking after our memory-store hosts

You are inheriting the machines behind our self-hosted Claude Managed Agents environment. Anthropic runs the agent loop and our hosts execute the tools. Some sessions attach memory stores, which are sets of memory files kept by Anthropic. The SDK's `EnvironmentWorker` (Python, TypeScript or Go) downloads them into the sandbox for the session.

Pick Linux or macOS when you add a machine, because self-hosted memory stores work only on POSIX hosts. A case-sensitive filesystem is recommended. Provisioning is one command, run before the worker starts:

```bash
sudo mkdir -p /mnt/memory && sudo chown "$USER" /mnt/memory
```

That parent directory is all you create. Each subdirectory is made by the worker when a session starts and deleted when the session ends. If you pre-create one to be helpful, the worker sees an occupied path and refuses the work item.

You also don't choose the subdirectory names. The path comes from the store's name, so "User Preferences" lands at `/mnt/memory/user-preferences/`, exactly where a cloud session would find it. No field overrides this, and you needn't tell the agent, since the session's system prompt describes the location.

Those two behaviors together explain our most common surprise. A second session attaching a store that is already mounted on the host needs the same path, finds it taken, and is refused. Two sessions therefore cannot mount one store on one host simultaneously. Giving every session its own sandbox solves it, and the container-per-session orchestration pattern does so automatically.

Self-hosted memory stores are unavailable on Claude Platform on AWS and on Claude Models on Google Cloud (Anthropic managed).